**Q: If I spell out my format in the system prompt, is that just as airtight as the old trick of writing Claude's opening words?**

Not quite. That trick, a prefill, is an `assistant` message placed last in `messages`, and it guarantees how the response begins. Only Claude 4.5 and earlier models that aren't retired on your platform accept it. A system prompt instruction carries no such guarantee, so your code should inspect the returned text.

The system prompt, which is the Messages API request's `system` field, is still the right substitute for two jobs. Describe the format there when you want something other than schema-following JSON, and ask for a direct answer there when you want no preamble. For JSON that must match a schema, use structured outputs instead.